**Body parameters of Update Environment**

The request body of Update Environment, the beta Claude API method at `POST /v1/environments/{environment_id}`, accepts five parameters: `config`, `description`, `metadata`, `name` and `scope`. They carry the environment's configuration, its descriptive text, user-provided key-value pairs, its name and its visibility. Every one of the five is optional, so a body holding a single field is a valid update:

```json
{"description": "Python environment with data-analysis packages."}
```